`com.anthropic.models.messages.batches` is the Anthropic Java SDK package for the non-beta Claude Message Batches API classes used with `client.messages().batches()`. It contains `BatchCreateParams` for building a submission, `MessageBatch` for the batch itself and `MessageBatchIndividualResponse` for one request's result. One type in the workflow lives elsewhere: `StreamResponse`, which wraps the batch results, is in `com.anthropic.core.http`.

```java
import com.anthropic.models.messages.batches.BatchCreateParams;
import com.anthropic.models.messages.batches.MessageBatch;
import com.anthropic.models.messages.batches.MessageBatchIndividualResponse;
import com.anthropic.core.http.StreamResponse;
```